**Pairing conversation: a first CMEK key for Claude Platform on AWS**

Noor is creating an AWS KMS key for customer-managed encryption keys (CMEK) while Tomas watches her screen. Her key policy, which gives the AWS account admin rights and gives Claude Platform on AWS access to the key, is already written.

**Noor:** I'm on Configure key. Symmetric, and Encrypt and decrypt for usage?

**Tomas:** Yes to both. Open Advanced options as well. Key material origin has to be KMS, and Regionality has to be Single-Region key, because Anthropic turns down multi-Region keys.

**Noor:** I gave it an alias. Now it lists roles under Define key administrative permissions. Should I tick mine?

**Tomas:** Tick none. Our policy already gives the account full admin control.

**Noor:** And the usage screen? Does Anthropic go under Other AWS accounts?

**Tomas:** No, that field stays blank, and so does the list of key users. The access that's needed comes from the policy.

**Noor:** Edit key policy already shows some text. Do I add ours below it?

**Tomas:** Click **Edit** and replace all of it. Then click **Next**, and **Finish** on Review. Open the new key and copy its ARN.

**Noor:** Done. I signed in to the Claude Console through AWS and opened Data retention, but I can't see Encryption keys.

**Tomas:** Switch the dropdown at the top to **Organization**.

**Noor:** There it is. I clicked **Add key** and typed a Display name, but our key isn't in the KMS key ARN list.

**Tomas:** Use **Enter ARN manually**, paste the key's own ARN instead of the alias ARN, and click **Add**. Stop there for now, since attaching it to a workspace can't be undone.